A quiz app developer wants Claude to answer multiple-choice questions starting directly with the letter. His current workaround strips introductory sentences from each reply with regular expressions.

Prefill in the Messages API addresses this on models that support it. Prefill means making the final entry in `messages` an `assistant` message. The response then continues immediately from that content, which constrains part of what the model writes.

```json
[
  {"role": "user", "content": "What's the Greek name for Sun? (A) Sol (B) Helios (C) Sun"},
  {"role": "assistant", "content": "The best answer is ("}
]
```

The same `messages` shape goes into the `params` of a Message Batches API request. He has to confirm support for his model before relying on it: on models that don't support prefill, a request ending with a partial `assistant` response returns a 400 error.